A tool function in programmatic tool calling, the Claude API feature where Claude's Python code calls your tools, has a fixed shape. It accepts a single dict of arguments and returns a string, which is the text of the `tool_result` you send back. When Claude's code needs structured data, it parses that string:

```python
rows = json.loads(await query_database({"sql": "<sql>"}))
```

In this line, `{"sql": "<sql>"}` is the argument dict for a tool called `query_database`.